The Efficacy Assessments subsection (8.1) of the clinical-trial-protocol skill's FDA clinical protocol template, kept in the anthropics/healthcare repository, asks for a discussion of the results of any study-specific procedures that will be provided to the participant. Radiographic or other imaging and laboratory evaluations are its examples. Where applicable, it also asks the protocol to address when endpoints will be assessed with respect to dosing of rescue medication.